A site reliability engineer learns that the Claude Security plugin for Claude Code tried a fix for one finding and then declined it. Hoping to salvage the draft, he searches the report folder for the rejected diff and finds nothing.

The draft is gone by design. The plugin does not keep a rejected fix attempt: neither its working tree nor its raw diff survives the run, because it was rejected. What he gets instead is the declined note, which carries what blocked the attempt along with the attempt's diffstat.

The fix job's working record, `patches.json`, offers no pointer either. It has no field naming a scratch directory or a saved diff, since the whole working ground is removed once the products are written. To fix the finding himself, he starts from the note's explanation and, where included, the report's original recommendation.